Two empty values behave differently in a parking-garage kiosk backend, and its developer can't see why. The service calls the Claude API through the Anthropic Go SDK (`github.com/anthropics/anthropic-sdk-go/v2`). An unset number appears in the outgoing JSON, while an unset list disappears.

The SDK applies the `omitzero` semantics introduced in the Go 1.24+ `encoding/json` release to its request fields. A field tagged `omitzero` is dropped when it holds its zero value. Which fields carry the tag depends on their type, for both body and query fields:

- Required primitives and a required `time.Time` lack `omitzero`, so zero is sent.
- `param.Opt[T]`, used for most optional primitives, is sent only when set.
- Maps, slices, string enums and structs other than `time.Time` are omitted at zero, even if required.

The kiosk's number is a required primitive, and its list is a slice. The library itself requires Go 1.25+.